Sudheer Anne, who is Head of Engineering, Capital at Stripe, is the featured speaker for a one-hour session on Oct 8, 2026, running from 12:00 to 1:00 PM PT. It forms part of the Guest Lecture: Leadership in Engineering series, which carries the notice "Views expressed are the speakers' own, not Anthropic's." On claude.com the session appears under the title "AI as an Engineering Leadership Multiplier."